A parser ported from Messages API streaming may wait for an event that opens or closes a content block, or check for the type `content_block_delta`. On a Claude Managed Agents stream, neither ever shows up, and no stop event ends the previewed event. What arrives for an `agent.message` preview is one `event_start` and then `event_delta` events whose delta type is `content_delta`. The mismatch is deliberate, and it reflects the separate wire format of event deltas, a beta feature.